Before writing a parser for plugin upload results, Dmitri wants to know which keys a successful reply carries.

In the Plugins API, Create Plugin Version (`POST /v1/organizations/plugins/{plugin_id}/versions`) returns HTTP 200 with the stored version, a JSON object whose `type` is always `plugin_version`. It has twelve fields: `id`, `components`, `content_scan`, `created_at`, `created_by`, `description`, `display_name`, `manifest_version`, `plugin_id`, `reach`, `release_notes`, and `type`.

His parser should accept null for all except `id`, `created_at`, `plugin_id`, and `type`. For example, `release_notes` is null when none were supplied. The object describes the version just stored, so to learn which version members are served, Dmitri reads the Plugin back.

Access is limited to Claude Enterprise organizations. The API is unavailable to Claude Platform (Claude Console) organizations and to organizations with HIPAA readiness enabled.